**New to webhooks and a little confused. One of our Claude Managed Agents routes returns 204 and another returns 201. Do they have to agree on some particular success code?**

They don't. A Managed Agents webhook endpoint acknowledges a delivery by returning any status in the 2xx range, so 200, 201 and 204 all count, and no specific code is required. Both of your routes are fine as they are. In a Python Flask handler, `return "", 204` is a compact way to finish. Return a 2xx for a repeated event too, which you can recognize by its unchanged top-level `id`. A request that fails signature verification in the SDK's `client.beta.webhooks.unwrap()` is different, and the handler can reject it with a 400.